Helm and Docker Compose are the two setup paths for an MCP tunnel in Claude Enterprise. The Helm setup deploys the tunnel on Kubernetes, while the Docker Compose setup deploys it on a Linux host. Each one includes a test tool call. The same two setups apply when replacing a tunnel marked "This is a beta tunnel": the new install follows one of them through the test tool call, next to the old install.